The Enterprise-Managed Authorization extension for the Model Context Protocol (MCP) provides centralized revocation. When an administrator revokes an employee's access, the identity provider (IdP) stops issuing ID-JAGs for that employee to any MCP client. An ID-JAG, or Identity Assertion JWT Authorization Grant, is the token a client exchanges for an MCP access token. Revocation has one limit: access tokens that were already issued keep working until they expire or are revoked.